**How to prepare and verify a scripted change to a Claude API telemetry destination**

A destination tells the Claude API which OTLP/HTTP endpoint receives its OpenTelemetry spans and how to authenticate there. These steps apply when you add, change, or delete one on the Claude API with the SDK or the CLI. Adding and changing destinations takes the admin role.

1. **Clear the API key from the environment.**

   ```bash
   unset ANTHROPIC_API_KEY
   ```

   If the variable is set, the SDK and the CLI send it instead of your sign-in or token. Check this first when such a request fails.

2. **Make the change, then watch for errors that point back at it.** A failed delivery shows as **Failing** in the Console's **Delivery** column, with the error on hover. Three errors likely come from values you entered:
   - Status 401 or 403: the authentication header is wrong.
   - Status 404: the path in the **OTLP endpoint URL** or the **Traces endpoint URL** is wrong.
   - "Redirect (status 3xx)": the endpoint sent the request elsewhere. Since the API won't follow it, enter the redirect's target URL instead.

3. **Send a request from a covered workspace.** Spans appear only if an enabled destination covers the workspace that the request came from.

4. **Allow time.** When a destination starts covering a workspace, that workspace's spans can take up to a minute to arrive.

5. **If nothing arrives, inspect the test request's headers.** When the `traceparent` header, which carries W3C trace context, has its sampled flag off, the API emits no span for that request, whatever the destination's settings are.